Only one shop is approved to do a plant's black oxide, yet nobody wrote that in the notes. The supply chain lead would hate to discover it after the bid package was already written.

Claude for Manufacturing's `supplier-quote-request` skill treats a commodity as single source in two cases: when its row in the approved suppliers table is marked so, or when it has exactly one approved supplier. The second test catches her unmarked row, because the skill tells Claude to count in code from the table rather than read the note alone. A single-source commodity is to be flagged loudly and first.

The most serious version arises when the only approved source is the implicated supplier, the one whose flag triggered the sourcing event. The skill says to state that before the request-for-quote package.